**A `subscriptions/listen` request for tool list changes**

The `subscriptions/listen` request below shows a Model Context Protocol (MCP) client on protocol version 2026-07-28 subscribing to tool list changes. It is a JSON-RPC 2.0 message with `id` 4. Its `params` hold `_meta`, which states the protocol version, the client's identity and its capabilities, and the `notifications` filter with `toolsListChanged` set to `true`.

```json
{
  "jsonrpc": "2.0",
  "id": 4,
  "method": "subscriptions/listen",
  "params": {
    "_meta": {
      "io.modelcontextprotocol/protocolVersion": "2026-07-28",
      "io.modelcontextprotocol/clientInfo": {
        "name": "example-client",
        "version": "1.0.0"
      },
      "io.modelcontextprotocol/clientCapabilities": {
        "elicitation": {}
      }
    },
    "notifications": {
      "toolsListChanged": true
    }
  }
}
```